A developer who wants help building a Model Context Protocol (MCP) server, but has not settled whether it should run as remote HTTP, as an MCPB bundle (a local server shipped with its runtime) or as local stdio, needs a starting point that asks about the use case first. In Anthropic's claude-plugins-official repository on GitHub, the mcp-server-dev plugin provides one. Its entry skill settles the deployment model, chooses how to design the tools and then passes the work to more specialized skills. That skill is `build-mcp-server`, version 0.1.0.